**Q: I'm fairly new to Claude Code and a teammate mentioned there's something from the marketplace for working with HawkScan. What is it, and what would it let me do?**

That is StackHawk HawkScan, a plugin listed in the Claude marketplace at claude.com/marketplace/plugins/stackhawk-hawkscan. According to its listing, it lets you configure, run, and interpret HawkScan DAST results inside Claude Code. DAST stands for dynamic application security testing. Those three verbs cover the stages of working with a scan: setting it up, executing it, and making sense of what it reports. The listing places all three inside Claude Code. It also says the plugin generates stackhawk.yml configs and converts security findings into prioritized fix tasks for your coding agent.